`code-reviewer` is the agent to which the `review-pr` command in anthropics/claude-cookbooks assigns the code review of a pull request. In step 3, the command tells Claude to use the Task tool with this setting:

```
subagent_type: "code-reviewer"
```

Claude is to pass the agent the diff and the changed files. According to the command, the agent analyzes five areas: code quality and best practices, potential bugs or issues, security concerns, performance considerations, and documentation and comments.